Token counts are available without spending anything: a Claude API application's logs may record them, and its code can supply them too. Applying the currently published prices to those counts yields a dollar amount for a planned latency test. The amount does not have to be exact on the first pass, so long as it is marked as "estimated". The result is the test's expected cost, the number a developer approves or declines ahead of any billed timing.